Diego signed in to his error tracker ten minutes ago, and now setup wants to open a browser for another approval. He asks why the first login cannot simply be reused. Setting up the Sentry triage quickstart for Claude Managed Agents (`anthropics/claude-quickstarts`) involves two OAuth grants with different jobs. Claude Code's Sentry plugin credential serves the interactive conversation. The grant that `oauth_setup.py` saves to the vault, the credential store on Anthropic's platform, serves unattended runs started by the schedule. The quickstart's `CLAUDE.md` tells Claude to explain both grants before the second browser window opens. It also sets limits: Claude must never inspect or copy Claude Code's credential storage, and must never put a Sentry token in `.env`, a shell variable or the agent prompt. Diego approves the second grant so the vault gets its own.